**`anchor="ctr"` and `algn="ctr"` for shape labels**

`anchor="ctr"` and `algn="ctr"` are the two settings that center a label inside a PowerPoint shape in the pitch-deck skill's XML reference, part of the Pitch Agent plugin in anthropics/financial-services. The first belongs on `<a:bodyPr>` and centers the text vertically. The second belongs on the paragraph's `<a:pPr>` and centers it horizontally.

```xml
<p:txBody>
  <a:bodyPr rtlCol="0" anchor="ctr"/>
  <a:lstStyle/>
  <a:p>
    <a:pPr algn="ctr"/>
    <a:r>
      <a:rPr lang="en-US" sz="1600" b="1">
        <a:solidFill>
          <a:srgbClr val="FFFFFF"/>
        </a:solidFill>
      </a:rPr>
      <a:t>Label Text</a:t>
    </a:r>
  </a:p>
</p:txBody>
```